**Sent an invitation to a typo'd address**

*Embarrassing one: I invited someone to our Anthropic organization and mangled the email. I'd love to fix it from the terminal. Can I edit the invite, or what do people do here?*

Delete it and create a new one. Invites in the Claude Admin API live at `/v1/organizations/invites`, and the operations on them are `create`, `list` and `delete`, with no `update` among them. With an Admin API key in `ANTHROPIC_API_KEY`, begin by finding the bad invite through the `ant` CLI:

```bash
ant beta:organization:invites list
```

Then use `ant beta:organization:invites delete` on it and `ant beta:organization:invites create` for the replacement. In the Python SDK (releases from August 26, 2026 on), the same three methods are on `client.beta.organization.invites`.